Claude Code entered Kindora's development in July 2025, when co-founder Justin Steele first tried it. Kindora builds funder prospecting tools for nonprofits, and at that time it had a working prototype. According to Anthropic's case study, the company then moved from that prototype to a launched beta in weeks. Steele described the effect this way: "We pushed 10 times more code than before, with fewer errors."